Yuki has just taken over administration of Claude in Slack at a software agency. She wants to see the groupings of access her predecessor created, starting with the most recent.

In Claude Tag these are Bundles, each of which can hold Plugins, GitHub repositories, credentials and domains. The Claude Tag beta API returns them through List Bundles:

```
GET /v1/organizations/claude_tag/bundles
```

The response lists the organization's Bundles, newest first by `created_at`, so the latest additions appear at the top. One kind is left out: a Bundle that Claude Tag manages for itself is not listed. Yuki notes in her handover file that the list is not a complete record of every Bundle that exists.